**Worked example: recording a newly connected CMMS in a Claude for Manufacturing profile**

Suppose a plant set up with the Claude for Manufacturing plugin has been reading maintenance data from exports. Its config profile, the `## Plant context` Markdown file written by the `onboarding` skill, lists these systems, as in the example in the contract file `config-profile.md`:

```markdown
### Systems

- **ERP:** Oracle NetSuite - live (supported)
- **CAD:** SolidWorks - file
- **CMMS:** Limble CMMS - file - connector options reviewed 2026-09-08
- **Documents:** Microsoft 365 - live (supported)
```

The plant then connects Limble CMMS through the `custom-connector` skill. Only Microsoft 365, Oracle NetSuite, Infor M3 and Autodesk Fusion can be `live (supported)`, so the new state for Limble is `live (custom)`.

1. **Scope the edit.** For a newly connected system, the contract names three places: the connector lines (`Connectors live` and `Connectors not live`), the system's own `### Systems` line, and the source clock table. The ERP, CAD and Documents lines are outside the change.
2. **Show both values.** The contract tells Claude to present the current and proposed values side by side. For the CMMS state, the current value is `file` and the proposed value is `live (custom)`.
3. **Apply only what is confirmed.** Any proposed edit that the user does not confirm is left unmade.
4. **Update the date.** The `Configured` field is updated as part of the reconfigure.
5. **Leave the version.** A profile at `Profile version` 2 stays at 2. Connecting a system changes values, and the contract increments the version only for a change of schema.